"Redirect (status 3xx)" is the delivery error shown when an OpenTelemetry destination's endpoint redirects a request from the Claude API. The API doesn't follow redirects when it delivers spans. To fix the error, find the URL that the endpoint redirects to and configure the destination with that URL. A `3xx` redirect also causes the API to disable the destination, so enable it again afterward.